On her laptop, a startup founder's embedded coaching calls connect every time. After she deploys the same code to the live server, clients can no longer get in, and nothing in the repository has changed.

The Meeting SDK Signature Playbook, included in the Zoom plugin for Claude in anthropics/knowledge-work-plugins, lists "Works locally but not in prod" as a common failure mode for Zoom Meeting SDK integrations. It points to two causes: different environment variables or a different secret, and clock skew on the production server, meaning its clock is off. Both sit outside the code she deployed. She should compare the production environment variables and secret with her local ones, since a wrong secret is a cause of "Invalid signature". Then she should check the production clock, because server time matters for the signature's `iat` and `exp` values.